A marketing team leader who wants more good content published, without every piece passing through them, needs a process that covers each stage: brief, draft, review, approval, publishing, reuse and measurement. Running, improving or setting up that process is the job of `content-production`, a skill included in the Kowalah plugin listed in the Claude marketplace.